Suppose a Java application already has an inventory client and wants Claude to check stock levels through it. The tool code can call that client directly, since the beta tool runner in the Claude API's Java SDK runs each tool as a lambda, and a lambda can use objects from the surrounding program. Database clients and API wrappers work the same way. The lambda is the second argument of `BetaRunnableTool.of`; below, `InventoryClient` and the input class `CheckStock` are the application's own types.

```java
InventoryClient inventory = new InventoryClient();

BetaRunnableTool checkStock = BetaRunnableTool.of(
    CheckStock.class,
    input -> BetaToolResultBlockParam.Content.ofString(inventory.stockFor(input.item)));
```